**Q: I keep seeing "form mode" and "URL mode" for MCP elicitation. I only remember plain elicitation. Are these both new, and how do they differ?**

Only URL mode was new. The Model Context Protocol proposal SEP-1036 (2025-07-22) updated elicitation, the mechanism by which servers request input from users, to support two modes.

Form mode is the elicitation that you remember, and the proposal gave that existing capability a name. It is in-band: a server requests structured data from the user, with optional JSON schemas to validate the responses.

URL mode is out-of-band: a server directs the user to an external URL for a sensitive interaction that must not pass through the MCP client. Pick form mode for something like a username and URL mode for something like a password. Later protocol changes appear in the current specification, not in SEP-1036.